Getting below-level students up to grade-level explanation, instead of giving them "just simpler tasks," is done by varying where each tier enters one progression: Observation → Representation → Explanation. The Above tier moves from Explanation to Extension (generalization, counter-phenomenon, quantification, engineering application). The At tier moves from Representation to Explanation using a standard CER, a claim, evidence and reasoning task. The Below tier begins with structured, supported work from Observation to Representation and then reaches Explanation through a scaffolded CER frame. This design is Rule R3 in the science reference of the `k12-lesson-differentiation` skill, from anthropics/k12-teacher-skills.